A developer at a food delivery company posts a chat notification for every Claude configuration change. Adding one credential produces two notifications, which looks like a duplicate bug.

They are two different Activity Feed events. Claude Tag records rule events, where a proxy rule is either a domain entry or the hosts and paths that get a Bundle credential:

* `ccr_agent_proxy_rule_created`: a domain entry or a credential is added.
* `ccr_agent_proxy_rule_updated`: a domain entry changes, or a credential's hosts or paths change.
* `ccr_agent_proxy_rule_deleted`: a domain entry or a credential is deleted.

Adding or deleting a credential, or changing its hosts, records both a credential event and a rule event. Here the pair was `ccr_agent_proxy_credential_created` and `ccr_agent_proxy_rule_created`, which the notifier can merge into one message. The Claude Tag API is in beta and open to Claude Enterprise organizations only.